**One enum that should have been two**

While writing a wrapper for a translation agency's Claude API calls, a developer defines a single option called `reasoning_level` and lists `adaptive` and `high` as its choices. A reviewer asks what happens when a project needs both.

The option merges two separate concepts. Thinking is the work Claude does before it answers. Effort sets how many tokens Claude spends on the whole response, which includes how often and how deeply it thinks, so its reach extends past the reasoning to the answer as well.

Their values don't mix. `adaptive` is a thinking type, under which Claude determines for each request whether to think, and it is not an effort level. `high` is an effort level. The wrapper needs one option for the thinking type and another for effort. On Claude Fable 5.2, `high` effort and higher means thinking before almost every reply.